**Q: Our admin controls plugins and hasn't turned on the Marketing plugin. I assume I can't repurpose webinars in Claude Cowork until that happens?**

You don't have to wait. The webinar repurposing prompt, which asks for a blog post, a LinkedIn thread, and three social posts, works without the plugin, so skip that step if your admin manages plugins and it isn't available yet.

Once you can add it, the Marketing plugin gives Claude Cowork a set of skills for content and campaign work: creating content, planning campaigns, analyzing performance across marketing channels, keeping brand voice consistent, tracking competitors, and reporting on what's working. You describe the task, and the relevant skill runs.